When a requested Zoom OAuth scope (a permission asked for at authorization) is denied, an app should fall back gracefully. Users should also be told why each scope is needed, and the app should request only the minimum set it requires. These three recommendations are the best practices given in `skills/general/references/scopes.md`, a reference file of the partner-built Zoom plugin for Claude in the anthropics/knowledge-work-plugins repository.